## Preparing directories for browser uploads

An upload path is checked a single time, ahead of the moment the driver opens the file, so no tool or process within the model's reach should have write access to the upload directories. A directory that does not exist yet permits no uploads, which means it has to be created in advance. Symlinks placed in such a directory have to be relative and cannot lead outside it. These rules govern the upload roots given to `BetaNodeFilePolicy` (its `uploadRoots` option) in the Anthropic TypeScript SDK's beta browser toolset, `browser_toolset_20260801`.